After six hours chasing missing notifications, a backend developer has ruled out plenty but found no cause. Her fear is that whoever picks it up tomorrow will repeat every check she already ran.

Anthropic's On-Call Kit gives long or inconclusive work like this its own format in the `lessons.md` log: the investigation entry, which exists so that no future session re-walks the same dead ends. It opens with a heading and a table of checks, each marked ✅ or ❌ with a link:

```
## {{date}} · Investigation: {{what}} · #{{tag}} · {{thread link}}
| step | result |
|---|---|
| {{check run}} | {{✅/❌ + link}} |
```

Four fields follow the table: Checked out on paper, Could not verify, Rabbit holes eliminated, and Confidence. Together they show the next reader what was confirmed, what remains open, which theories are dead and how sure the investigator is.